**"Deprecated and Contradictions" (Zoom plugin, React Native Video SDK)**

"Deprecated and Contradictions" is a troubleshooting page in the React Native Video SDK skill of the partner-built Zoom plugin, a Claude plugin in the anthropics/knowledge-work-plugins repository. It lists six known inconsistencies and risks, which it describes as "Observed from crawled docs/reference and local package analysis." The six are a naming inconsistency in examples, README duplication and quality issues, a deprecated annotation helper surface, "not supported" notes in the share docs, API surface drift, and a constraint on external quickstart verification. Each entry carries one recommended action.